During a handover, an operations lead needs to see from a terminal which GitHub repositories one Claude Tag Bundle lets Claude write to or only read, without building any tooling. A single curl call to the Claude API's beta Get Bundle Repositories endpoint answers that. She sets `BUNDLE_ID` to the Bundle's identifier, which starts with `capp_`, and `ANTHROPIC_API_KEY` to her key, then runs:

```bash
curl https://api.anthropic.com/v1/organizations/claude_tag/bundles/$BUNDLE_ID/repositories \
    -H 'anthropic-version: 2026-10-21' \
    -H 'anthropic-beta: experimental-claude-tag-2026-10-21' \
    -H "Authorization: Bearer $ANTHROPIC_API_KEY"
```

The key travels as a bearer token in the `Authorization` header. The JSON that comes back names the repositories as GitHub names them now. Access to a personal account's repositories, and access that Claude's GitHub App cannot currently use, will not appear in it.